**My understanding is that in the riv2025-long-horizon-coding-agent-demo, deployments kick off when the agent pushes its code. Is that how it works?**

That's right. The agent in this archived re:Invent 2025 demo runs a git push to the `agent-runtime` branch, and the push triggers two GitHub Actions workflows. One is `deploy-preview.yml`, which deploys the generated app to S3 and CloudFront to produce a preview URL. The other, `deploy-infrastructure.yml`, runs a CDK deploy and then writes `deploy-state` to SSM Parameter Store, the AWS service the project uses for state coordination.